Over 100,000 foster and adoptive families have been approved in total by child welfare agencies with help from one technology company, according to an Anthropic customer case study. Those agencies also saw annual approvals of foster and adoptive families rise by about 30%, the days needed for approval fall by about 18%, and time on administrative work drop by 20-40%. The case study lists these numbers as the overall impact of Binti.